**Leaving space for a future CA change**

Replacing a certificate authority (CA) on a Claude Enterprise MCP tunnel calls for free capacity, and a tunnel has only two places for CAs. With several clusters, those places can fill quickly, since any install of the tunnel stack that has a setup token adds one. Picture a tunnel that is deployed by Helm chart to two clusters so that it survives the loss of either. To avoid using up both places, the best practice is for the clusters to share your own CA.